A workspace ID or a list of agent IDs may be needed alongside the issuer URL when you register it with an MCP server's authorization server for workload authorization grants (a by-request Claude Managed Agents beta on the Claude API). For agent IDs, include every agent that calls the server in a multiagent session; an inline agent uses the identity of the session's agent. For a workspace ID, use the workspace where the sessions run, and note that it covers every current and future agent in it.